# Withheld variables in Claude Code's cached server-managed settings

Server-managed settings are the configuration that Owners of a Claude for Teams or Claude for Enterprise organization define in the claude.ai console. Claude Code fetches them at startup and keeps a cached copy for later launches. Most cached settings apply immediately, but certain variables in the cached `env` block are withheld until the server confirms the payload for the current session. Withholding prevents a cached proxy, certificate authority, endpoint or credential from redirecting, intercepting or re-authenticating the fetch that confirms the payload.

| Category | Examples |
| :- | :- |
| Proxy and TLS | `HTTPS_PROXY`, `NODE_EXTRA_CA_CERTS`, and the mTLS client certificate variables `CLAUDE_CODE_CLIENT_CERT` and `CLAUDE_CODE_CLIENT_KEY` |
| API routing and provider selection | `ANTHROPIC_BASE_URL`, `CLAUDE_CODE_USE_BEDROCK`, `CLAUDE_CODE_USE_VERTEX`, endpoint URLs such as `ANTHROPIC_BEDROCK_BASE_URL` |
| Authentication credentials | `ANTHROPIC_API_KEY`, `ANTHROPIC_AUTH_TOKEN`, `CLAUDE_CODE_OAUTH_TOKEN` |
| Configuration directory | `CLAUDE_CONFIG_DIR` |

Claude Code v2.1.223 or later also withholds credential-source and configuration-directory selectors:

- Workload Identity Federation variables such as `ANTHROPIC_FEDERATION_RULE_ID` and `ANTHROPIC_IDENTITY_TOKEN`
- The selectors `ANTHROPIC_PROFILE` and `ANTHROPIC_CONFIG_DIR`
- The operating-system directory variables `HOME`, `XDG_CONFIG_HOME`, `APPDATA` and `USERPROFILE`

Only the server-fetched cache is hardened this way. Endpoint-managed settings, which are deployed to devices through MDM or `managed-settings.json`, are unaffected.

A failed startup fetch does not release these values. By default the CLI continues on unexpired cached settings, with exceptions, and everything withheld stays withheld until a fetch succeeds. When the cache is expired or missing, a developer on a saved Team or Enterprise claude.ai login usually can't start a session. A session that does start can run without server-managed settings, although the device's endpoint-managed settings still apply.